**Our router picks a provider per call. Will that break fallback credit?**

*We reach Claude through both the Claude API and Microsoft Foundry, and each request goes wherever the router sends it. It's the same model family, so I expect tokens to be portable.*

They aren't portable. Fallback credit, a beta under the header `fallback-credit-2026-07-01`, is available on both of those platforms, but a credit token from a refusal is redeemable only on the platform that issued it. When the router sends the retry elsewhere, it fails with a 400:

```text
fallback_credit_token: was issued on a different platform
```

You have two fixes. Pin the retry to the platform that returned the refusal, or remove the token and let the retry run on the other platform without it.